**Remote validation of a Java-derived schema**

Remote validation is the check that the Claude API applies to a structured outputs JSON schema on receiving the request. It has a counterpart in the Claude Java SDK, local validation, which examines the schema derived from a Java class without sending any request. Of the two, the local one is the check that a developer can disable, by passing `JsonSchemaLocalValidation.NO` to `outputConfig`, as in `.outputConfig(BookList.class, JsonSchemaLocalValidation.NO)`, where `BookList` is the class that describes the response.